**Timeline: from empty host to a standalone Cardputer-Adv**

This sequence follows the m5-onboard skill, part of the cwc-makers plugin in Anthropic's claude-plugins-official repository, through provisioning a fresh device with UIFlow 2.0 and the Claude Buddy apps.

**Before any script.** The skill instructs Claude to run `python3 --version` or `python --version` and to install Python through the host's native package manager if the check fails. `git` is optional: `/maker-setup` falls back to fetching the GitHub tarball with `curl` and `tar` when `git --version` fails.

**Startup.** The orchestrator, `onboard.py`, performs a preflight. A missing `esptool`, or a missing `pyserial` in the rare case that `scripts/vendor/` was pruned, leads to an offer to install with pip; callers without interactive stdin get a manual-install hint.

**Detection.** `detect.py` discovers the port and identifies the chip. The reference file `hardware_signatures.md` links chip and I2C fingerprints to a model and firmware.

**Download and flash.** `fetch_firmware.py` obtains the image through the M5Burner API, and `flash.py`, a wrapper around esptool, writes it.

**App install.** `install_apps.py` copies the bundle's `.py` files into `/flash/`. Common serial routines (paste mode, hard reset, boot-log capture) are kept in `mpy_repl.py`, and `uiflow2_nvs.md` documents the NVS keys, their types and their failure modes.

**Optional check.** `smoke_test.py` exercises I2C, the LCD, the speaker and the buttons.

**`DONE`.** Once `m5-onboard go` shows this banner, the device is ready to use on its own. The slide switch on the Cardputer-Adv's right edge controls power in both directions, the internal LiPo battery runs the board when it is unplugged, and USB-C recharges it.